`computer_20251124` and `computer_20250124`, the earlier beta versions of Claude's computer use tool, carry two kinds of token overhead. They add 466–499 tokens to the system prompt, and each tool definition costs about 735 input tokens, a figure measured with `computer_20250124`. Neither number applies to the `computer_toolset_20260801` toolset, whose default declaration adds about 4,500 input tokens.